So that a credential never travels in cleartext, the standalone proxy of Anthropic's Sandbox Runtime (srt) does not, by default, let an allow verdict set headers on a plain-HTTP request. Allow verdicts come from the decider, the host's process that approves requests. A host that wants those header edits on plain HTTP must turn them on when it starts `srt-proxy`, by adding this flag:

```sh
--plaintext-header-set
```